**Q: What sections can I choose from when the ai-governance-legal plugin's policy-starter skill drafts an AI policy?**

The policy-starter skill, which lives in Anthropic's claude-for-legal GitHub repository and drafts AI usage policies for attorney review, offers a scope checklist of ten possible sections:

1. Scope
2. Permitted and prohibited uses
3. Approval and review
4. Disclosure
5. Data handling
6. Training and certification
7. Incidents and reporting
8. Enforcement
9. Review cadence and ownership
10. Glossary

The skill has Claude present this checklist before drafting, and the user selects which of the ten to include. The draft then contains only the sections that the user picked, in the checklist's order.